**Calling Set Connector Request Block on an already blocked connector**

Set Connector Request Block (`POST /v1/organizations/connector_request_blocks/{directory_connector_id}`) creates a Connector Request Block, the object that stops an organization's members from asking for one directory connector. When such a block is already present for the connector, the endpoint does not change it. The existing block is left as it is, and the call returns it. The endpoint is part of the Claude API's Connectors API, which is in beta and available only to Claude Enterprise organizations.